**Is there a way for a Managed Agents agent to carry on working, and see my messages, while a slow tool call is still in progress?**

Yes. Set `async_tools: {type: "enabled"}` when you create the session. The agent can then continue working and read messages while its tool calls run. In the TypeScript SDK:

```ts
const session = await client.beta.sessions.create({
  agent: agent.id,
  environment_id: environmentId,
  async_tools: { type: "enabled" },
});
```

The setting is off when you omit it, and it is create-only, so it can't be turned on for an existing session. Enabling it is recommended for new sessions. Be aware that it changes how your client answers tool calls, so review that part of your code before enabling it.